# Worked example: a click that opens an unexpected tab

This example uses Claude's browser use tool (`browser_toolset_20260801`, Messages API), where your executor runs each browser action and returns a `tool_result`. Claude is in a documentation tab and clicks the "Pricing" link, element reference `ref_5`. The page opens the link in a second tab that Claude never requested. Unless the executor reports it, Claude can find that tab only by calling `list_tabs`.

The executor answers with a short acknowledgment and a `browser_state` block, the structured description of open tabs. Here it left `tab-1` in front, so that entry is marked active:

```json
{
  "type": "tool_result",
  "tool_use_id": "toolu_01EgTXj1FjE2FCTt2zNFWLao",
  "toolset_name": "browser",
  "content": [
    { "type": "text", "text": "Clicked element ref_5." },
    {
      "type": "browser_state",
      "tabs": [
        { "tab_id": "tab-1", "title": "Documentation", "url": "https://example.com/docs", "active": true },
        { "tab_id": "tab-2", "title": "Pricing", "url": "https://example.com/pricing" }
      ],
      "state_changes": [{ "type": "tab_opened", "tab_id": "tab-2" }]
    }
  ]
}
```

Because text and block are both present, Claude receives `Clicked element ref_5.`, a blank line, and a `Tab Context` footer written by the API. The footer holds `- Executed on tab_id: tab-1` and then `- Available tabs:` with one line for each of the two tabs, neither labeled `(current)`. The API takes the `Executed on` value from the call's `tab_id` input when Claude supplied one and otherwise falls back to the active tab, which is `tab-1` in this block.

Suppose instead that the click opened the tab and then failed. The result would have `is_error: true`, and error results can't carry `browser_state`, so no `tab_opened` entry is sent for `tab-2`. The executor lists the tab in `tabs` on the next result that succeeds.